**Claude for iOS design refresh: requirements**

The Claude for iOS design refresh is a new look for Anthropic's iOS app, and it has two requirements. The device must run iOS 26 or later, and the Claude app must be up to date. Users have nothing to turn on. Because the rollout is gradual, the refreshed look is not reaching all users at the same moment.